**Per-message effort compared with a top-level change**

Per-message effort, a Claude API beta on select models, is the preferred way to shift effort during a conversation. It adds a `system` message with the new level and alters nothing that came before, so the cached prefix keeps matching. The alternative is editing the request's top-level effort value between requests, which can invalidate the prompt cache entirely or in part.